**Q: If my browser drops the connection to the Managed Agents road trip planner and reconnects, the stream just replays what I missed, right?**

No. The Claude Managed Agents event stream is a tail, not a replay, and streaming previews are never persisted. The road trip planner quickstart handles this by re-fetching the session's event log first, on every connect. Its browser opens one EventSource on `/api/stream`, a thin proxy of the session's server-sent events (SSE) tail that keeps the API key on the server, and reconnecting is the browser's job. That log-first habit is how resuming works in the app: reload the page in the middle of an answer and it renders what streaming rendered.